**`user.tool_confirmation` for calls marked `ask`**

`user.tool_confirmation` is the event with which a client allows or denies a tool call in Claude Managed Agents. In a session with async tools, the client decides as soon as any tool-use event arrives with `evaluated_permission` set to `ask`.

```python
client.beta.sessions.events.send(
    session.id,
    events=[{"type": "user.tool_confirmation", "tool_use_id": call.id, "result": "allow"}],
)
```

The other `result` in this Python call is `"deny"`. Sending `"allow"` for a custom tool is not yet the signal to run it: the client starts the tool once the server echoes the confirmation.